**Meta-summarization with Claude**

Meta-summarization is a two-stage way of condensing a large amount of text. The Claude Cookbook guide "Summarization with Claude" (published August 7, 2024) demonstrates it in Python on legal documents. The text is cut into smaller pieces called chunks, each chunk gets its own summary, and a last request merges those partial summaries into one overall summary. The technique fits two situations: one document that is very long, and many related documents, such as a set that all concern the same client.

The two stages run on different models. Interim chunk summaries come from Haiku (`claude-haiku-5-5`), and the combined summary at the end comes from Sonnet (`claude-sonnet-5-5`).

The merging request has to explain what Claude is reading, because its input is a run of notes and not a contract. All chunk summaries are pasted into the prompt with `"".join(chunk_summaries)`, and the prompt opens this way: "You are looking at the chunked summaries of multiple documents that are all related. Combine the following summaries of the document from different truthful sources into a coherent overall summary". The system prompt for this call is "You are a legal expert that summarizes notes on one document."

The final summary keeps the same shape as the chunk summaries. The prompt lists the six sections again:

1. Parties involved (sublessor, sublessee, original lessor)
2. Property details (address, description, permitted use)
3. Term and rent (start date, end date, monthly rent, security deposit)
4. Responsibilities (utilities, maintenance, repairs)
5. Consent and notices (landlord's consent, notice requirements)
6. Special provisions (furniture, parking, subletting restrictions)

Each section is written as bullet points inside its own XML header, for example `<parties involved>`. Where the material does not explicitly state a detail, the prompt tells Claude to write "Not specified".